**Our MCP tunnel is old, so I figured I'd follow the standard upgrade steps and see what happens. Any risk?**

Yes: steps meant for a different starting point can cut the tunnel off. In Claude Enterprise, an MCP tunnel needs migrating when it doesn't run a supported release or when it needs a later one, and the procedure depends on what it runs now.

Open the tunnel's page in **Organization settings > Tunnels** (https://claude.ai/admin-settings/tunnels) before running anything. What appears there, such as a **Connect tokens** section, a banner or a **Beta token**, identifies the starting point. From that you'll know whether to upgrade normally, follow the alpha-release upgrade, replace the tunnel, or request access first.